No privilege log gets reviewed on a matter that hasn't been through intake, for two stated reasons: the conflicts check is the gate, and "a privilege log review is work product that needs to live in the matter file." The test is whether the matter's slug appears in `~/.claude/plugins/config/claude-for-legal/litigation-legal/matters/_log.yaml`. An absent slug leads to a refusal and a direction to run `/litigation-legal:matter-intake` first, so that conflicts are checked and a workspace exists. Anthropic's privilege-log-review skill, in the claude-for-legal litigation-legal plugin, labels this step its unbypassable conflicts gate.